Creating a workspace on Claude Platform changes nothing about the ones already there: existing workspaces and their Developer API keys stay as they are. This matters for Enterprise Frontier Safeguards (EFS), the beta Zero Data Retention offering for eligible organizations, because EFS covers every request in a workspace where it's in effect. An organization that wants EFS for only some traffic can add a workspace for that traffic, then send that workspace's Developer API key or workspace ID with the chosen requests.